"Should we present these things as new teammates?" An internal communications writer is drafting the memo that introduces AI agents to her company, and a coworker has warned that staff may see them as rivals. She looks for how another company describes them.

Rakuten rejects both labels. Asked by Anthropic about the end state Rakuten is building toward, Yusuke Kaji, its General Manager of AI for Business, said: "We do not see AI agents as future colleagues or competitors. They are systems around us." The remark comes from a Q&A about Rakuten's use of Claude Managed Agents, Anthropic's suite of APIs for cloud-hosted agents.

Kaji also described where those agents sit in daily work. Rakuten integrates them with Slack, Microsoft Teams and its own Kanban-style task system, where users create tasks and assign them to agents, and the workspace and artifacts are shared with colleagues.